After a Zoom Contact Center flow has started, the integration has to respond as the engagement changes state and as the context switches. Four state changes are listed for it to handle, written as `start`, `hold`, `resume` and `end`. The list comes from the partner-built Zoom plugin in anthropics/knowledge-work-plugins, where it appears in the lifecycle pattern of the skill `build-zoom-contact-center-app`.